**Q: Do I pass the requester's user ID to pull up their spend limit increase request?**

No. The Claude API's beta Get Spend Limit Increase Request endpoint identifies a request by the request's own ID, not by the user who made it. It has a single path parameter, `spend_limit_increase_request_id`, a string holding the ID of the spend limit increase request you want. That value goes at the end of the URL:

```
GET /v1/organizations/spend_limit_increase_requests/{spend_limit_increase_request_id}
```

User IDs appear in the response. In Anthropic's example, values like `"user_01WxYzAbCdEfGhJkMnPqRsTu"` show up as `user_id` inside objects such as `actor` and `resolved_by`.